Tomasz has already reissued a developer's gateway key, yet the developer still gets an instant credential error on each turn in Auto mode. New Code sessions in **Manual** mode work. The setup is Claude Desktop on third-party (3P) with an LLM gateway.

That pattern means the gateway, or the provider behind it, is rejecting requests that ask for the provider's Auto mode review. When the rejection is a `401`, what the user sees depends on how they authenticate. With a static API key, Code shows `Credentials rejected` right away. Where users sign in through an identity provider, the session can first retry for a few minutes, and Code then shows `Authentication failed`. Neither message mentions Auto mode. Tomasz should bring the gateway in line with the Auto mode review requirements, since the built-in safety check doesn't take over after these errors.